**Reviewing Claude Desktop's log zip before sharing it**

Names and other details from your environment can turn up in Claude Desktop's logs, so go through the files before passing them on. You'll find them packed in a zip file in Downloads. Desktop writes that zip file when you open **Help > Troubleshooting** and select your system's log item: **Show Logs in File Manager** for Linux, **Show Logs in Finder** for macOS, or **Show Logs in File Explorer** for Windows.